**Counterarguments in a debate simulator artifact that uses Claude**

A debate simulator artifact that uses Claude is an interactive practice tool with Claude working inside it in real time. It does not replay pre-written responses. Counterarguments are generated on demand, and they adapt to the specific position the user is defending. The user is asked whether to allow the artifact's use of Claude the first time it happens.